**Worked example: a bid with a violation and no cost history**

Suppose a plant using the Claude for Manufacturing plugin runs a request through the `customer-inquiry-intake` skill, which recommends whether to quote. The plant has a capability profile, the record of what it can build, but no cost history.

*The check.* The part is 6061-T6 with clear anodize, and it fits the size envelope. It calls for a true position of 0.0005 in on the 4x mounting holes, while the plant's demonstrated capability on 3-axis milling is 0.002 in. That tolerance is a constraint violation, and it goes on the separate list where the skill keeps violations.

*The missing input.* With no closed work orders to draw on, Claude has no comparable job, and so the commercial half of the judgment is absent. The skill tells Claude to score on capability and dates alone in this case, and to state that it has done so. Missing cost history is one of two degradations that the skill's bid/no-bid reference requires to be stated openly. The other is a missing capability profile, which does not apply here.

*The output.* Step 4 of the reference, "Recommend, never decide", limits the result to `bid` or `no_bid`. If Claude recommends `bid` here, the tolerance violation stays attached on its own list. The result is still an ordinary bid with reasoning, and it is not labelled as some third kind of recommendation.

*What the estimator receives.* The person pricing the job gets the `bid`, the listed violation, the statement that only capability and dates were scored, and reasoning that they can read and disagree with.